`end-run` stops dynamic workflow runs (beta) on a self-hosted Claude Managed Agents server. It takes the place of `runs` in the `cma-server sched` command that lists open runs. Use `end-run <session-id> <run-id>` for one run, or `end-run <session-id> --all` for all of a session's runs. An ended run can't be resumed. On Kubernetes, ending a single run looks like this (use the earlier object names if the server values file sets `earlierNames: true`):

```bash
kubectl -n cma-server exec deployment/cma-server -- /usr/local/bin/cma-server sched -config /etc/cma-server/config.yaml end-run <session-id> <run-id>
```